**Eight cost lines for every model (Python)**

Five token lines plus one line each for web search, code execution, and session usage: that is how a model's spend appears at full detail in Claude's beta Usage and Cost Analytics API. The `cost_type` values are `tokens`, `web_search`, `code_execution`, and `session_usage`. This Python snippet keeps only the cache-read line:

```python
client = anthropic.Anthropic()

rows = client.beta.organization.analytics.cost.list(
    starting_at="2026-08-01T00:00:00Z",
    ending_at="2026-09-01T00:00:00Z",
    group_by=["model", "cost_type", "token_type"],
)

for row in rows:
    if row.group.cost_type == "tokens" and row.group.token_type == "cache_read_input_tokens":
        print(row.group.model, row.cost.amount)
```

The layout comes from `group_by=["model", "cost_type", "token_type"]` on `cost.list`.